**Q: My state machine for outgoing Claude Managed Agents events goes sent → seen with `null` → seen with timestamp. A `user.define_outcome` never reaches the last state. What did I get wrong?**

The middle step is not universal. Your machine assumes that the first sighting of an event always has `processed_at` equal to `null`. That describes a queued `user.message`, but `user.define_outcome`, `user.custom_tool_result` and `user.tool_result` are processed on receipt and echoed with `processed_at` already populated. A UI that insists on `null` first never clears for them.

Decide by the field's value, not by how many times you have seen the event. If `processed_at` is populated on the first sighting, mark the event acknowledged immediately. If it is `null`, keep it pending until the timestamp arrives.